Sofia administers developer laptops at a logistics company and has deployed Claude Code managed settings that isolate Bash commands. She has two questions: can a developer switch the isolation off, and can a developer add to the lists she wrote?

```json
{
  "sandbox": {
    "enabled": true,
    "failIfUnavailable": true,
    "network": {
      "allowedDomains": ["github.com"]
    }
  }
}
```

The first answer is no. When `sandbox.enabled` or `sandbox.failIfUnavailable` is set in managed settings, the managed value applies. `enabled` turns the sandbox on, and `failIfUnavailable` makes Claude Code exit with an error at startup if the platform doesn't support the sandbox or the dependency check fails.

The second answer is yes. Claude Code merges array keys across the settings scopes a session loads, so a developer can append entries to her lists. To restrict that, Sofia uses the managed-only locks that limit which sandbox settings developers can change.